A two-person landscaping firm spots a public contract that looks perfect, and the co-owner who handles paperwork wants to know what could rule them out immediately.

The go/no-go reference of the grant-rfp-writer skill, part of Anthropic's Small Business plugin, makes eligibility the first check and treats its items as hard stops, where any single miss ends the bid. She goes through six:

- Entity type: exactly which kinds are named, such as nonprofit, for-profit, government, educational or tribal.
- Registration status: SAM.gov active and unexpired, UEI issued, state charity registration current.
- Certification requirements: whether the work is set aside for 8(a), HUBZone, WOSB, SDVOSB or small business.
- Size standard: under the threshold for the stated NAICS, by the stated measure.
- Geography: limits on place of performance, service area or state of incorporation.
- Prior award status: some programs exclude current or recent grantees.